Yusuf joined a translation agency this month and can't find any way to bring his saved logins into the side panel of the Claude desktop app. His deskmate, who started last year, still lands on the client portal already signed in.

Their organization, on a Team or Enterprise plan, has turned off **Import cookies from other browsers** for Claude's built-in browser. When cookie import is off, users don't see any option to import cookies, and the desktop app refuses an import. Yusuf isn't locked out of the portal, because users can still sign in to sites directly in the built-in browser. His deskmate's case is explained by timing: cookies and site data imported earlier stay until the user clears their browsing data or they expire, so turning the setting off doesn't remove them.